Retention rose from 20% to 23% after a sales software company changed the model behind its AI messaging, and its AI Product Lead, Tyler Phillips, credited the model change as the sole cause. Anthropic's customer story on the company also reported a 15% increase in customer retention rates. The company was Apollo, and the model that it had deployed in production was Claude 3.5 Haiku, the winner of Apollo's earlier blind test.